# Choosing storage for the MCP Inspector in Docker

The MCP Inspector container keeps its server list, OAuth state and secrets in `/home/node/.mcp-inspector`. A container has no OS keychain, so what you mount at that path also decides where secrets go.

| What you mount | Secret store | After a restart |
| - | - | - |
| Nothing | Memory | Lost; secrets last for the session only |
| A volume | `secrets.json` on the volume, mode `0600` | Kept |

**Mount nothing when a clean start is acceptable.** The directory sits in the writable layer, so a container started with `--rm` discards it and the next run is empty.

**Use a named volume when you want servers and secrets back next time.** Add `-v mcp-inspector-data:/home/node/.mcp-inspector`. This turns on file storage of secrets, and the file is plaintext unless you give the Inspector a key (as a file, through `MCP_INSPECTOR_SECRET_KEY_FILE`). With no key, every acquired OAuth token, saved client secret and saved stdio `env:` value is written in the clear to `secrets.json`. The readers then include root, all members of the host's `docker` group, and whoever obtains a backup, snapshot or copy of the volume.

**Bind-mount a host directory only with its ownership in mind.** Unlike a named volume, the directory keeps its host ownership. On Linux, either add `--user "$(id -u):$(id -g)"` or `chown` the directory to uid `1000`. Otherwise saves fail with `EACCES`.

**Do not bind-mount the secrets file by itself.** The Inspector does not recognize such a mount as durable, and the file cannot be replaced atomically.